Marketing at a meeting-room booking startup wants a "certified audit trail" badge on the website, after hearing that engineers verify Anthropic's signed record of access events every day. A developer is asked to approve the copy.

The badge would misstate what the record is. It is the transparency log on Claude Platform, a beta part of Access Transparency that is available to eligible customers. Anthropic provides it for the customer's information. It is not designed or certified to satisfy any security, privacy or regulatory requirement, and the customer is responsible for determining whether it fits its own obligations.

The developer declines the word "certified" and offers a plain description instead: the team cryptographically verifies that no Access Transparency event was removed or altered after being committed to the log. A passing verification supports that statement and does not prove that every access was recorded.